**`DANGEROUSLY_BIND_ALL_INTERFACES` in the Docker image**

`DANGEROUSLY_BIND_ALL_INTERFACES=true` comes already set in the MCP Inspector (v2) Docker image. Inside the container the Inspector has to bind `0.0.0.0` to be reachable through Docker's `-p` port publishing, and binding every interface requires this opt-in. The setting governs the container's interfaces only. Which host interfaces can see the Inspector is decided by how you publish the port.